Nadia, a product manager, is logged in to her team's project board in her everyday browser. She asks Claude in Claude Desktop's Code tab to look at the board, and the app's built-in browser shows a login screen.

The Browser pane uses a browser profile separate from your personal browser, so her existing login isn't there. The pane is meant for building and testing your app and for sites that don't need your identity.

When you want Claude to act as you in your logged-in sessions, use the Claude in Chrome extension instead, because it shares your browser's login state. For the project board, Nadia should use the extension. For checking a prototype on a dev server or reading public documentation, the Browser pane in Desktop is the right tool.